# Four Thinking Types Side by Side in a Claude Tool Loop

A tool loop on the Claude API has two moments when thinking can show up: before Claude's first tool call, and after your code returns a tool result. The thinking type chosen for the turn decides what each moment holds.

| Type | Ahead of the first call | Once a result arrives |
| --- | --- | --- |
| Adaptive | If the request warrants it | If the result warrants it |
| Extended (deprecated) | Every time | Requires a beta |
| `"between_tools"` | No reasoning | No reasoning; progress updates are returned with text |
| `"disabled"` | Nothing | Nothing |

The adaptive row holds for every model that has adaptive thinking. Extended thinking is the only type certain to think before the opening call, yet without the beta it produces no thinking after results.

The last two rows are easy to confuse. Neither type yields reasoning at either moment. They differ after a tool result, where `"between_tools"` still delivers progress updates with text and `"disabled"` delivers no thinking of any kind.

Placement is the subject of interleaved thinking, which changes where thinking blocks appear in the turn. It doesn't control whether Claude can make several calls in sequence, since chaining works with it and without it. Client tools and server tools are both covered, and a single response that uses server tools can carry thinking blocks between its calls.

A `thinking` block doesn't always hold reasoning. When Claude makes a remark before calling a tool, the remark comes as a `text` block, or on some models as a progress update inside a `thinking` block. Code that collects those remarks has to read both block types.